Two streams of data reach the Amazon S3 bucket of a sports statistics chatbot, and its maintainer wants only one of them to stop. The copies of transcripts can end, while the rest should carry on as it does today.

This Claude Platform workspace uses customer-owned storage with Enterprise Frontier Safeguards (EFS, in beta), where the two streams have separate settings in the Claude Console. Under **Safety Case and Transcript storage**, the maintainer selects **Not copied to your storage**. That ends delivery of both Transcripts and Safety Cases to the bucket. The **Enterprise Frontier Safeguards** card stays selected, and **Sealed Safety Data storage** is left alone.

The work ends there. Because the bucket continues to receive Sealed Safety Data, the later steps for retiring a bucket don't apply: the maintainer doesn't delete the storage destination and doesn't remove Anthropic's access to the bucket.